Codebase synthesis is the fourth and lowest-fidelity input source in `/claude-api build-eval`, the workflow for building evals of Claude applications. It generates candidate inputs after reading the system prompt, tool descriptions, and any docs or tests. The developer should be told clearly about its low fidelity. Evals synthesized without anything real as an anchor come out simplistic, and steering them afterwards costs the developer more than writing the cases would have.